Someone who wants Claude to help choose a hotel on the basis of Tripadvisor reviews needs a way for Claude to query Tripadvisor's hotels data. A server that supplies tools for those queries is listed in the Claude marketplace, where it carries an "Add to Claude" link. That listing is the Tripadvisor plugin.